**Q: When did the Usage, Cost and Rate Limits tabs come out for Anthropic API users?**

Their release date was June 27, 2024, according to a reference answer in the evaluation set of the Claude Cookbook "Retrieval augmented generation" guide, published July 2, 2024. A reference answer is the expected response that the guide's pipeline gets graded against. It named three tabs, Usage, Cost and Rate Limits, which covered API usage, billing details and rate limits. In the guide's recorded summary-indexing run, a generated answer that gave the date and those three kinds of information was graded correct even though it did not list the tab names.